**My IT team said they're "claiming the domain" for Claude. I have a Pro account on my work address and a Free one on Gmail. Are both going away?**

Only the one on your work address. Domain claiming is a process that an admin of a Claude Enterprise organization initiates. Once it is under way, every personal Claude account tied to the company's email domain (for example, @yourcompany.com) will close, whether its plan is Free, Pro, Max, or Ultra.

The claim reaches only accounts on the organization's verified domain, which means your work email. A separate Claude account registered to a personal address, such as Gmail or Yahoo, isn't affected, so your Gmail account stays as it is.